**Q: In the Windsor.ai web analytics plugin for Claude, the google-analytics-4 skill is also where I'd get my average position in Google Search, isn't it?**

No. Average position belongs to a different skill, google-search-console. The Windsor.ai for Web Analytics plugin divides the work this way: google-analytics-4 analyzes Google Analytics 4 (GA4) data for a website or app, including sessions, users, new users, engagement and conversions/key events. The google-search-console skill analyzes a site's organic Google Search performance, meaning clicks, impressions, CTR (click-through rate) and average position. Both skills get their data through Windsor.ai.